**Q: We're on Google Cloud, not AWS. I figure resumable uploads matter for big Zoom recordings going to GCS. Does the Zoom plugin's example use them?**

Yes. The Google Cloud Storage example in the Recording Download Pipeline of the Zoom plugin (anthropics/knowledge-work-plugins) sets `resumable: true` and comments that it is important for large files. It uses `@google-cloud/storage`, opens a write stream with `bucket.file(filePath).createWriteStream()`, and pipes the Zoom download stream (`response.data`) into it. A promise wraps the transfer, resolving with the `gs://` path on `finish` and rejecting on `error`. This shortened version omits the metadata options:

```javascript
const gcsFile = bucket.file(filePath);

return new Promise((resolve, reject) => {
  const writeStream = gcsFile.createWriteStream({
    resumable: true  // Important for large files
  });

  response.data.pipe(writeStream)
    .on('finish', () => resolve(`gs://your-recordings-bucket/${filePath}`))
    .on('error', reject);
});
```